`days_of_cover` is the measure that the inventory-planner skill in Anthropic's small-business plugin uses for how long an item's stock will last.

```
days_of_cover = (stock_on_hand + units_on_order) ÷ stockout_velocity
```

`stockout_velocity` is the higher of the item's 7-day and 28-day daily sales rates. Inbound stock counts, which is why `units_on_order` is added to `stock_on_hand`. The skill's reason is that flagging an item as urgent when a delivery is about to land teaches the owner to ignore the urgent list.